**How to add a GraphQL category to the Claude Code Security Reviewer Action**

The Claude Code Security Reviewer (`anthropics/claude-code-security-review`) is a GitHub Action that has Claude review code changes for vulnerabilities. These steps add one custom category, meaning an extra group of weaknesses for Claude to look for.

**Step 1: Create a text file.** Put your custom categories in a text file in the repository, for example `.github/custom-security-categories.txt`.

**Step 2: Write the category in the default format.** A custom file should look like the default categories. Each category opens with a descriptive header in bold, written as `**Category Name:**`. Below it goes a bulleted list of specific vulnerabilities or patterns, each described clearly enough to act on. The documentation's technology-specific example follows this shape:

```
**GraphQL Security:**
- Query depth attacks allowing unbounded recursion
- Field-level authorization bypass
- Introspection data leakage in production
```

**Step 3: Reference the file in the workflow.** Give the file's path to the `custom-security-scan-instructions` input under `with:` in the step that uses the action:

```yaml
- uses: anthropics/claude-code-security-review@main
  with:
    custom-security-scan-instructions: .github/custom-security-categories.txt
```

**Step 4: Read the results on the usual scale.** Custom categories fall under the same HIGH/MEDIUM/LOW severity guidelines as the default ones. A field-level authorization bypass in a GraphQL service is therefore rated by the same guidelines as a finding from a built-in category.